A developer of a chess-coaching app followed a walkthrough for enabling Claude Opus 5.6 and now wants to try a different model that is also labeled a Covered Model. Do the same steps apply?

On Claude Models on Google Cloud (Google managed), Covered Models, a group that includes Claude Opus 5.6, require 30-day data retention. The exception is for customers who qualify to use them with zero data retention, and your account team is who to ask about qualifying.

The requirement is shared, but the way to meet it depends on the model. For Claude Opus 5.6, you turn on data sharing, which gives Anthropic access to your prompts to that model and its responses. For any other Covered Model, open its page from Google Cloud's "Anthropic's Claude on Google Cloud models" documentation and follow the steps there to enable it.